**The `offline_access` scope for MCP clients**

`offline_access` is a scope that a Model Context Protocol (MCP) client wanting refresh tokens MAY request. It goes in the `scope` parameter of the authorization request and the token request. The permission has a condition in the 2026-07-28 MCP authorization specification for HTTP-based transports: the authorization server metadata has to contain `offline_access` in `scopes_supported`. Even then the client MUST NOT assume that a refresh token will be issued.